**Replacing canned captions in a smart-home troubleshooter**

When a thermostat drops offline, a home-automation app has Claude Fable 5.1 query the hub, the router and the device logs. The model comments only now and then, so the developer fills the gaps with hard-coded captions such as "Working…".

Claude Fable 5.1 can supply real captions through progress updates, the short notes that it writes before tool calls. To get more of them, ask in the system prompt, with wording such as:

```text
Before you call a tool, write a short note that tells the homeowner what you found and what you are checking next.
```

The feature is in beta. Set `display: "updates"` and send the `thinking-display-updates-2026-08-18` beta, because `"updates"` without it returns a 400 `invalid_request_error`. Each tool call has at most 1 update, Claude can skip any of them, and a block can arrive empty. Show nothing for an empty block.